Why can a subagent open a file the coordinator saved but know nothing of what the user told the coordinator earlier? In a Claude Managed Agents (beta) multiagent session, the filesystem is common to all agents, while conversation history and tools are not shared. If the user asked for results sorted by date, the coordinator has to put that instruction in the delegated message or write it to disk. The boundary that keeps history and tools apart is the thread, the context-isolated event stream in which each agent runs.